# Decision guide: which disk-space error did Claude Code report?

Two codes signal a storage shortage. `ENOSPC` means the disk or volume is full, and `EDQUOT` means your disk quota is used up. Claude Code can report either one at startup or at the end of a non-interactive `claude -p` run, and the response depends on which moment it was.

**Did the session never start (macOS or Linux)?** Then the private temp directory `could not be created`.

- With `is full (ENOSPC)`, free space on the volume in the message, or set `CLAUDE_CODE_TMPDIR` to a directory on a different volume.
- With `your disk quota on the volume holding /tmp is used up (EDQUOT)`, delete files of your own on that volume that you no longer need.
- With only bare system text such as `ENOSPC: no space left on device, mkdir '/tmp/claude-501'`, you are seeing how versions before v2.1.309 reported the problem. The same remedies apply.

**Did a `claude -p` run finish with `Claude Code could not save` on stderr?** Then part of the run wasn't written to disk. If the unsaved part is the transcript, resuming that session may show a conversation with pieces missing.

- With `the disk is full (ENOSPC)`, clear space before the next run on the disk that holds your output file or the path in the message.
- With `your disk quota is used up (EDQUOT)`, free space or ask for a larger quota before running again.

**Can the exit code tell you about a failed save?** It can when the output format is text or `json`, or when the message names `output sent to a file`, because those runs exit with code 1. Other `stream-json` runs keep their usual exit code.